Pasting the summary into a new `user` message was the first idea for a knitting-pattern helper, and the Python code overwrote the stored chat as soon as the summarizing call returned, whatever came back. The last few row-count corrections were meant to stay intact behind it.

Keep-tail compaction on the Claude API (beta `compact-2026-09-04`, model `claude-opus-5-6`) handles the swap another way. With `summary` as the response to a compaction request over the older messages and `recent` as the messages held back:

```python
if summary.stop_reason == "compaction":
    history = [{"role": "assistant", "content": summary.content}, *recent]
```

Two details differ from the first attempt. The returned `summary.content` re-enters the conversation under the `assistant` role and sits in front of the kept messages. The replacement also happens only when `stop_reason` equals `"compaction"`; with any other value, this code leaves `history` as it was.